To name the right package in the result of a test run that failed or was stopped, an async tool loop on the Claude Messages API has to remember that name while the work runs in the background. The loop can do so by storing an identifying input alongside the call's `tool_use_id`. In Python, Anthropic's example saves it with `packages[tool_use_id] = package`, and a failure's `content` then begins with the name:

```python
f"{package}: {type(error).__name__}: {error}"
```